A freelance game designer named Priya found a plugin that changes the look of Claude Code in the Claude desktop app, and she wants to know who built it and whether anyone has checked who that developer is.

The Claude marketplace page for Modify Your Claude Code Desktop by MakeBox answers both questions. The plugin is made by MakeBox AI, and its developer tier is Verified. According to the marketplace, Verified plugins come from developers whose identity Anthropic has verified, so the label tells Priya that Anthropic has confirmed who the developer is. If she wants to find the plugin again by browsing, it sits under the category Claude settings.